**What happens to money you added on top of your Claude plan**

Last month Oksana, a freelance translator, paid extra on top of her Claude Pro subscription to get through a large contract. Part of that balance is unspent. She plans to cancel and assumes the remainder will return to her card, or that she can spend it gradually afterward.

Neither assumption holds. That purchased balance is made of usage credits, and cancelling a Claude Pro, Max, or Ultra subscription doesn't refund any usage credits that were purchased. The balance does stay on her account, but usage credits can only be used with an active paid plan. Since her cancellation takes effect at the end of the current billing period and Claude Pro remains usable until then, that remaining stretch is her chance to spend the credits without paying for another period.